Data Pipeline Language (DPL) is Matillion's proprietary, YAML-based language for defining data pipelines, and it was designed to be human-readable. Matillion initially assumed that LLMs could not understand a language with no public training data. According to Anthropic's case study, which does not name the model version, Matillion found that Claude understood DPL immediately, with no training required, and generated valid pipeline definitions consistently.